**Q: Blank page problem here. What goes into a good prompt for getting Claude to build a personal app?**

The example prompt in Claude Academy's "Build a custom bucket list" use case is a handy model, and it covers four things:

- **Concept:** browsing life experiences as if in a beautiful, high-end boutique.
- **Design standard:** a world-class iOS app in which typography, spacing and hierarchy feel curated.
- **Required features:** experiences by category, saving to "My List," toggling between browsing and saved items, and satisfying interactions when selecting items.
- **Content:** beautiful life experiences to populate the app, plus "some additional fun surprises."

To adapt it, keep the four parts and fill each one with your own idea, look, features and starter content.